At a consulting firm on a seat-based Enterprise plan, juniors hold Standard seats and partners hold Premium seats. The administrator has been editing caps on extra Claude spending person by person and wants one rule per type of seat.

Seat-tier spend limits for usage credits, the credits that let members work past their included usage, apply to every user in a tier. As an Owner or Primary Owner, he goes to Organization settings > Usage and selects the "By group" tab, which lists Standard seats and Premium seats. Beside the current limit he clicks "...", then "Edit limit." He either picks "Set dollar amount" and enters a figure or picks "Unlimited," and saves with "Set limit." This option exists only on seat-based Enterprise plans, so an Owner on a Team plan cannot set limits by seat tier.